The trust rule for appended content on the Claude API assigns file text to one of two places. A file the user expects Claude to follow can go in a user message. Text the user wouldn't expect Claude to trust, such as stored memory or a file other people can edit, goes only in a `tool_result`, the block that returns a tool's output. The choice arises when such content is appended to a conversation instead of rendered into `system`, as preserved thinking requires on models like Claude Fable 5.2 and Sonnet 5.5+, where editing earlier content invalidates thinking blocks.